The `meeting-sdk/linux` skill in the partner-built Zoom plugin for Claude separates two recording approaches for meeting bots. Raw recording is the one to use when the bot must own the PCM audio and YUV video itself or feed an AI pipeline directly. Cloud recording combined with webhooks is the one to use when the requirement is Zoom-managed assets after the meeting, namely MP4, M4A or transcript files.